After pushing a marketplace and plugins to an organization, an administrator can check that Claude Code received them. For a CI run, add two flags to the non-interactive command:

```bash
claude -p "check" --output-format stream-json --verbose
```

The output includes an `init` event that names each loaded plugin under `plugins`. For an individual machine, the check is interactive: launch Claude Code and look for the marketplace and plugins in the list shown by `/plugin`.